**Design note: dependencies and name lookup for a Java service that calls Claude**

*Core dependency.* The service builds with Maven and uses the Anthropic Java SDK. The POM entry has group `com.anthropic`, artifact `anthropic-java` and version `3.24.0`:

```xml
<dependency>
    <groupId>com.anthropic</groupId>
    <artifactId>anthropic-java</artifactId>
    <version>3.24.0</version>
</dependency>
```

*Moving to a cloud platform.* If the service later reaches Claude through a cloud platform, the entry above stays and a second artifact joins it with a matching version. The candidates are `anthropic-java-vertex`, `anthropic-java-bedrock`, `anthropic-java-foundry`, `anthropic-java-aws` and `anthropic-java-google-cloud`. For Claude Platform on AWS we would add `anthropic-java-aws`, which is separate from the Bedrock artifact. For Claude Models on Google Cloud (Anthropic managed) we would add `anthropic-java-google-cloud`, which is in beta and separate from the Vertex artifact.

*Finding type and method names.* Engineers who need an unfamiliar SDK name inspect the jar directly. `jar tf <anthropic-java-core jar> | grep -i <term>` searches the jar's entries for a term, and `javap -classpath <jar> com.anthropic.models....` shows what a class offers. Either is quick enough for this job.

*Rejected alternative.* We considered a small reflection program that would enumerate SDK members. It would have to be compiled and run on its own, and the first build is slow. In many environments that build gets backgrounded, and whoever launched it ends up polling. The chosen workflow is to write the actual code from the names found by `jar tf` or `javap`, then treat any `cannot find symbol` compiler error as the pointer to a mistaken member.